Samir, a solo developer who runs Claude agents on a home server for bookkeeping clients, wants a single terminal command to end a job he started by mistake. He has his API key and both identifiers in shell variables.

The Claude API's beta Stop Work endpoint stops a work item, which is a unit of work in a self-hosted environment. With curl the call is:

```bash
curl https://api.anthropic.com/v1/environments/$ENVIRONMENT_ID/work/$WORK_ID/stop \
    -H 'Content-Type: application/json' \
    -H 'anthropic-version: 2026-10-21' \
    -H 'anthropic-beta: managed-agents-2026-04-01' \
    -H "Authorization: Bearer $ANTHROPIC_API_KEY" \
    -d '{}'
```

`$ENVIRONMENT_ID` and `$WORK_ID` fill the two path parameters, and the key travels as a bearer token in the `Authorization` header. The `-d` option makes curl send a POST. Because the body is empty, `force` stays `false` and Samir's job shuts down gracefully.